**Does a sample format for Claude have to be flat? Our competitor reports have a SWOT section with subsections.**

No, the example template in your prompt can be nested XML. For competitor analysis, wrap everything in a `<competitor>` element and put the SWOT breakdown (strengths, weaknesses, opportunities, threats) one level deeper:

```text
<competitor>
  <name>Rival Inc</name>
  <overview>A 50-word summary.</overview>
  <swot>
    <strengths>- Bullet points</strengths>
    <weaknesses>- Bullet points</weaknesses>
    <opportunities>- Bullet points</opportunities>
    <threats>- Bullet points</threats>
  </swot>
  <strategy>A 30-word strategic response.</strategy>
</competitor>
```

`<name>`, `<overview>`, `<swot>` and `<strategy>` sit directly under `<competitor>`, while the four SWOT fields live inside `<swot>`. Introduce the block with a line like "Output following this example format:" so that Claude treats it as the structure to reproduce.